**Q: What was wrong with AI-drafted legal documents before Wordsmith moved to Claude? An NDA is an NDA, surely?**

Wordsmith's CEO, Ross McNairn, sees a real difference between drafts. Anthropic's case study of Wordsmith says legal documents require precise formatting, specific language and contextual understanding, and that existing solutions produced "homogenized" documents that looked AI-generated rather than professionally crafted. McNairn put it this way: "If it's spitting out a really average homogenized NDA, it's not that helpful." Output that "structurally understands the blueprint of what a good legal document looks like," he said, "brings you into a whole different league of usefulness." Wordsmith made Claude the core of its drafting engine.